Fine-grained control over API usage costs is the purpose of one setting that Anthropic described on September 10, 2024. The setting is a spend limit, its period is monthly, and it applies to one environment at a time, so a developer with several Claude deployments can cap spending for each environment. The environments that carry these limits in the Anthropic API Console are Workspaces.